**Unscheduled overtime and availability above 100%**

Among the denominator traps listed by the `daily-production-report` skill in Anthropic's Claude for Manufacturing plugin is unscheduled overtime. A machine that ran hours it was never scheduled for can log more run time than planned production time, pushing availability (run time / planned production time) above 100%. The skill's instruction to Claude is "Report it; do not clamp it to 100%." An availability of 118%, for example, is a finding about the schedule definition, and silently capping it hides both the overtime and the definitional problem.